**Q: Can I benchmark a Claude API message thread by replaying one request many times, with and without it?**

No, you need whole conversations. A message thread lets calls after the first send only their new messages, and each such continue needs the ID of the last response. A standalone request probe can't supply that chain.

Run full conversations, either on your eval or in the application's own timing, and compare a threaded version against an unthreaded one. Keep prompt caching on in both. A thread caches nothing and the model still reads the whole conversation, so the number you want is what the thread adds on top of caching.